Path B and Path C are two of the routes that the Common Room roi-attribution skill offers. Path B takes at most 10 named opportunities and checks whether Common Room was on them first. It works at the contact level, sees workflow actions only, and requires action logs to be enabled. Path C handles the broad question "How much of all our pipeline/won did Common Room source". Its answer is limited to outcomes plus an activity trend, and it is labelled as correlation.